**What is answering on port 8410?**

After routing his agent's web traffic through a proxy, a developer at a plant-nursery marketplace scans his server and finds a new open port, 8410, bound to every network interface.

This is the listener that self-hosted Claude Managed Agents opens for the egress gateway, an optional proxy between the sandboxes and the internet. The listener is off by default, sits on its own port apart from API requests, and asks for the gateway's key.

It deserves care. It speaks plain HTTP, and its answers carry stored credential values, so nothing but the gateway should be able to reach it. The Compose stack and the server Helm chart already let only the gateway through. If he runs the server any other way, for instance directly under a service manager, he must set up the same restriction himself.